Managing app projects and workspaces from Claude is handled by a group of seven tools. Two are for listing (`caffeine_list_projects`, `caffeine_list_workspaces`), two are for showing (`caffeine_show_project`, `caffeine_show_project_preview`), and two create or delete a project (`caffeine_create_project`, `caffeine_delete_project`). The seventh is `caffeine_go_live`. All seven belong to the Caffeine connector, the Claude marketplace entry for the AI app builder Caffeine, which requires a caffeine.ai account.